**The virtual display went away mid-task**

Partway through a computer use session on the Claude API, your executor may find the screen locked or unreachable just as Claude asks to see it. The call still needs an answer, so describe the problem in a message with the `user` role:

```json
{"role": "user", "content": [{"type": "tool_result", "tool_use_id": "toolu_01A09q90qw90lq917835lq9", "toolset_name": "computer", "content": "Error: Failed to capture screenshot. Display may be locked or unavailable.", "is_error": true}]}
```

The ID shown is an example and must match the call being answered. This is the error `tool_result` for the `screenshot` member of `computer_toolset_20260801`.